Reusing a shell script from another project, a developer on a weather-alert chatbot deployed with the wrong organization ID. Now **Test setup** says "Anthropic could not assume the verify role".

For Enterprise Frontier Safeguards (EFS, in beta) customer-owned storage on Claude Platform, the **Connect storage** dialog's command must be run exactly as shown, so that the external ID and role names are right. After a changed organization ID, run the dialog's command again. Terraform may then stop because the organization ID changed, and its message says what to add to the command.

CloudFormation has an exception. If your stack's name differs from the one in the dialog's command, handle it as a changed `RoleDigest` instead: open the stack whose deploy succeeded and check **Created time** on **Stack info** and `BucketName` on **Outputs**, since the next step depends on what they show.